**Regional endpoints on Google Cloud (Google managed)**

A regional endpoint on Claude Models on Google Cloud (Google managed) sends requests only to the region you name. Its region value is a specific region, such as `"us-east5"` or `"europe-west1"`, and its host has the form `{region}-aiplatform.googleapis.com`. The type is intended for single-region data residency or strict compliance mandates. Only Claude Sonnet 4.6 and earlier models are served on regional endpoints.